Before launch, the lead engineer of a museum audio-guide app has a scattered list of safeguards and no way to tell what's missing. The app uses Claude to answer visitors' questions about exhibits, and the team wants it classified as a non-promptable offering, which requires limits enforced by the product.

On Claude Platform, the guardrails for this purpose fall into three groups, and sorting the list against them shows the holes:

- **Guardrails that limit output.** Return your own data through structured outputs, or answer only from sources you control and check replies with citations.
- **Guardrails that limit instructions.** Write every instruction yourself and protect against hidden instructions.
- **Guardrails that keep limits working.** Screen requests and replies, check for workarounds, test the limit, monitor it, and fix gaps.

If the museum's list has nothing about testing or monitoring, the third group needs work.